**Q: We're on Claude Enterprise and lots of staff still have personal Claude accounts under our company email. Can we shut all of them down?**

Yes. On Claude Enterprise plans, an organization can close every personal Claude account on its domain by claiming and migrating the accounts on that domain. Turning on single sign-on (SSO) doesn't do this. Employees who are added to your SSO application keep their existing Free, Pro, Team, Max or Ultra accounts and can switch between those and the Enterprise account through the profile icon with their initials in the bottom left corner. Each of those users can also close their own personal account and bring over what can be moved, but claiming and migrating accounts is the route for closing all of them.